**I'm diffing legacy Usage and Cost API output against the new analytics endpoints, and some field values disagree. Which differences are intentional?**

These values differ in the Usage and Cost Analytics API (beta):

| Field | Legacy | Analytics |
| --- | --- | --- |
| `workspace_id` of the default workspace | `null` | Its real ID |
| `inference_geo` on usage with no geo | `"not_available"` | `null` |
| `service_tier` on usage with no tier | `"standard"` | `null` |
| `service_tier` on cost | `standard` or `batch` | The actual tier |
| `amount` | `"123.45"` | `"123.450000"` (six decimals) |

Cost rows also gain `list_amount`, the cost at list prices. The filter `inference_geos[]=not_available` keeps working and selects rows that have no inference geo. For Claude Enterprise organizations, `workspace_id` is `null`, so the first table row doesn't apply to them.